Buyers on Etsy see the right picture when they pick a colour or style if the listing's photos are linked to those options. For sellers who want variation photos, or one photo per colour, the Claude plugin Bulk Photo & Video Upload for Etsy includes a skill that makes these links. The skill is called photos-for-options.